After a rival released offline mode, the head of product at a field-service company realized his plan for the next two quarters was in the wrong order. He has been shuffling rows in a slide by hand and losing track of which version is current.

In Claude Cowork, the skill for this is `/roadmap-update`, which belongs to the Product Management plugin. It updates, creates or reprioritizes a product roadmap, so it serves a team revising an existing plan as well as one with no roadmap yet. He adds the Product Management plugin, opens `/roadmap-update` in Claude, and describes the change in priorities he wants. The same plugin includes `/competitive-brief`, which has a different purpose: it creates a competitive analysis brief. If an admin manages plugins in his organization, Product Management may not be available to him yet.